Deployment automation often has to stand up and retire workspaces but has no reason to call a model. On Claude Platform on AWS, one IAM Allow statement covers that job. Place it in the `Statement` array of a policy that declares `"Version": "2012-10-17"`, then attach the policy to the CI/CD role. This pattern is the provisioning automation example policy, and it carries no inference permissions.

```json
{"Effect": "Allow", "Action": ["aws-external-anthropic:CreateWorkspace", "aws-external-anthropic:GetWorkspace", "aws-external-anthropic:ListWorkspaces", "aws-external-anthropic:UpdateWorkspace", "aws-external-anthropic:ArchiveWorkspace"], "Resource": "*"}
```